**The `thinking` field on always-on models: omit it, then tune effort**

`thinking` (`Thinking` in the C# and Go SDKs) is the Claude API request field that sets the thinking mode. On a model with thinking always on, the value `{"type": "disabled"}` returns a 400 `invalid_request_error`, whereas a request with no `thinking` field uses adaptive thinking. Cost and latency are reduced through the effort level instead. The error message recommends `low` to minimize thinking:

```json
{
  "output_config": {"effort": "low"}
}
```